**Q: I've been reading about the Upbound plugin in the Claude marketplace, and my impression is that its Hub skill is read-only, just for looking things up. Have I got that right?**

No, the skill's description covers changes as well as lookups. The skill that ships in the Upbound plugin is named `upbound-hub`, and its description opens with the words "Query and mutate Upbound Hub". Querying is the reading side, and mutating means making changes. Upbound Hub, the thing being read and changed, is described there as the central API for an Upbound Platform deployment. The skill appears under "What's included" on the Upbound plugin's marketplace listing, where it is labeled as a Skill.